**Q: We've attached user profiles to some of our Anthropic Workspaces. How can I get Terraform to list only the Workspaces that use particular profiles, and are there limits I should know about?**

Use the `user_profile_ids` argument of the `anthropic_workspaces` data source in the Anthropic Terraform provider. It is a List of String, and the result holds only the Workspaces that have one of the listed user profiles attached. Profile IDs take the form `uprof_...`.

```hcl
data "anthropic_workspaces" "by_profile" {
  user_profile_ids = ["uprof_..."]
}
```

The filter accepts at most 10 IDs, and an empty list matches nothing at all. Paging is also restricted: `before_id` isn't accepted together with this filter, so you page forward with `after_id`.